**Writing directions for a backup owner**

Before going on leave, Keisha is writing a handover note for the second organization owner at her parks department. Every month someone has to pull a table of Claude usage by product, and her draft just says "find the detailed report somewhere in the admin area." Her backup needs an actual path.

The report comes from the **Breakdown** tab in the Claude government organization admin portal, a beta view of usage and estimated spend by member, product, or model. The path has two parts:

1. In the organization admin portal, go to **Usage > Analytics**.
2. Select **Breakdown**, the tab next to **Overview**.

Keisha adds one more line for what follows: set **First day** and **Last day** to a range of up to 31 days, set **Group by**, **Each row covers**, and **Sort by**, and click **Apply**.